**The IP allowlist that changed nothing**

Claude's warehouse queries were being blocked at a publisher's Google Cloud perimeter, so Sanjay, the network engineer, did what usually works. He added Anthropic's published egress IP range to an access level. The queries kept failing, and his next idea was to admit the calling project by its number.

Both approaches are wrong for the BigQuery connector in Claude Tag, which answers `@Claude` mentions in channels. Claude's queries reach a VPC Service Controls perimeter from inside Google Cloud and not from that IP range, so the allowlist doesn't help. The source the perimeter sees is a Google Cloud project that Anthropic owns and can change without notice, so it should not be admitted by number. Sanjay needs an ingress rule that admits Claude's service account from any source (`*`), bearing in mind that any valid key for that account then passes, leaked ones included.